Dana looks after her company's continuous integration setup on github.com. A pull request needs a one-line fix in a workflow file, and she wants to know whether the team's pull request agent is able to push that kind of change.

The agent is PR Steward, which acts on github.com as the Claude GitHub App. In an Anthropic-hosted environment, the app holds read and write permissions on contents, pull requests, and issues. Three more grants depend on the installation:

* Read on checks and statuses
* Write on Actions
* Write on workflows, which an installation can grant on github.com

The last one answers Dana's question. Write on workflows is the permission that lets PR Steward push changes to workflow files, so she checks whether her organization's installation of the Claude GitHub App grants it.